`expected_content_sha256` is an optional argument to `memories.delete` in Claude Managed Agents memory stores, a public beta feature for text files that persist across sessions. Supplying it turns the call into a conditional delete that depends on the memory's content hash. A memory object exposes that hash as `content_sha256`, so the value can come from an earlier read. In the Python SDK, with `mem` as the memory read earlier:

```python
client.beta.memory_stores.memories.delete(
    mem.id,
    memory_store_id=store.id,
    expected_content_sha256=mem.content_sha256,
)
```